Some mornings, a ski resort's conditions bot fails with this text in a 400 `invalid_request_error`: `` `tool_use` ids were found without `tool_result` blocks immediately after ``. The bot combines web search with two in-house functions, one for lift status and one for snow depth.

In a follow-up to a mixed `tool_use` response from the Claude Messages API, meaning one that holds client tool calls plus a server tool that hasn't run yet, that message has two possible causes. Either a client `tool_use` block received no `tool_result`, or text or other content sits ahead of the `tool_result` blocks.

The developer should check both. Every client call, such as the snow-depth lookup, needs a `tool_result` whose `tool_use_id` matches the call's `id`. The user message must also contain nothing except those blocks, so a leading line like "Sensor data:" has to go. The waiting web search call gets no `tool_result`.